# One day or a range: choosing dates for Get Connector Usage

The Claude API's Get Connector Usage endpoint, `GET /v1/organizations/analytics/connectors`, is a beta analytics endpoint that reports per-connector usage to Claude Enterprise organizations holding a `read:analytics` key. It accepts two ways of naming time, `date` and `starting_date`, and a request may use only one. Both are UTC dates in YYYY-MM-DD form, no earlier than 2026-01-01.

**Choose `date` for a daily view.** It selects exactly one day, which suits a chart with one point per day.

**Choose `starting_date` for a period total.** It marks the inclusive start of a range and enables rollup mode, which returns one row per entity for the entire range. This is the right choice for a question such as "how many people used this connector last quarter", because of how rollup treats each kind of number. Addable counters are summed over the days. A distinct count is never summed where that could count someone twice. Depending on the field, its range value is recomputed exactly over the window, approximate with typical error under 2%, null, or an exact per-day sum (used for creation-event counts, whose daily values cannot overlap).

**Add `ending_date` when the period has a fixed end.** It is exclusive, valid only with `starting_date`, at most today, and at most 366 days after the start. Omitted, it becomes today, a value resolved once when the first page is served and kept for the remaining pages.

**Allow for freshness either way.** Data typically lags by one day, with variation by query, and figures may shift by a few percent over the following days.